**What revoking under Setup tokens does and leaves behind**

The **Setup tokens** area, found on a tunnel's page in claude.ai, is where an Owner (Owner or Primary Owner) revokes a setup token for a Claude Enterprise MCP tunnel. A setup token is the credential that can add or revoke a certificate authority (CA) on the tunnel. Revocation disables the token, but any CA that the token already added stays in place. For each token, therefore, the Owner also compares the CA fingerprints printed from the tunnel's installs with the entries under **Certificates** on the same page.